**Two ways a rollout can go: a comparison from Anthropic's guide on scaling agentic coding**

The foreword of Anthropic's guide on scaling agentic coding across an organization contrasts companies that deploy agentic coding successfully at scale with organizations that approach the change haphazardly. Both outcomes are Anthropic's characterization.

| Successful deployment at scale | Haphazard approach |
|---|---|
| Development cycles become faster. | The organization often meets resistance to adoption. |
| Engineers are freed from repetitive implementation tasks. | Results are often inconsistent. |
| Engineers can focus on architecture and innovation. | Opportunities to fundamentally reimagine how software gets built are often missed. |

Tool choice alone does not explain the gap, in Anthropic's account. After working with engineering teams across various industries and company sizes, Anthropic says it identified the critical factors that separate thriving agentic engineering cultures from struggling ones. Its conclusion is that picking the right tool is only part of success. The rest depends on thoughtfully orchestrating change in four areas: workflows, team dynamics, skill development, and even the way engineering success is measured.

The foreword sets this contrast against a shift that it dates to the year before its writing, when tools like Claude Code became table stakes for engineers (a baseline expectation) and served as a force multiplier for organizations of every size. With that shift in place, the foreword says, technical leaders face the critical question of how to extend agentic coding tools beyond a handful of early adopters to the whole engineering organization.